Priya leads a small backend team and keeps hearing that coding work can be handed to AI programs running on servers somewhere else. She wants a technical explanation, but her calendar is too full for a live event.

One session fits that constraint: "Scaling development with remote agents: Best practices and deep dive with Augment Code." It is a webinar from Augment Code and Anthropic, listed on claude.com as on demand, so it is not tied to a scheduled date. The two companies present it as a technical deep dive into how remote agents, meaning AI agents that run in the cloud, are transforming software development. The featured speakers are Cal Rueb, Member of Technical Staff at Anthropic, and Lior Neumann, Member of Technical Staff at Augment Code.